**Update Workspace URL on Google Cloud (Anthropic managed)**

Update Workspace on Google Cloud (Anthropic managed) is served from `claude.googleapis.com` at this address:

```
https://claude.googleapis.com/v1/projects/$ANTHROPIC_GOOGLE_CLOUD_PROJECT/locations/global/claudeOrganization/invoke/v1/organizations/workspaces/$WORKSPACE_ID
```

The URL first names the project through `$ANTHROPIC_GOOGLE_CLOUD_PROJECT`, then the `global` location, then `claudeOrganization/invoke`. After those segments comes the endpoint's usual Claude API path, `/v1/organizations/workspaces/{workspace_id}`, with the ID of the Workspace to change. As a result, `/v1/` occurs twice in the full URL.